**Which IAM actions belong in the policy for an app that calls Claude Platform on AWS? One of our apps signs its requests and another uses a key.**

Both apps need the same three actions, and the one with the key needs a fourth. Any IAM principal that calls Claude Platform on AWS must be granted:

- `aws-external-anthropic:CreateInference` on the workspace
- `sts:GetWebIdentityToken`
- `sts:TagGetWebIdentityToken`

That list is enough for the app that signs requests with Signature Version 4 (SigV4). The principal that authenticates with an API key also needs `aws-external-anthropic:CallWithBearerToken`. A key doesn't replace the IAM requirements, including the two STS actions. Grant `CallWithBearerToken` to the principals that should be allowed to use API key authentication.